# Worked example: a team change and its spend limit on Claude Enterprise

Suppose an organization on a Claude Enterprise plan has usage-based billing, the only kind for which group spend limits are relevant. It syncs groups from its identity provider (IdP) through SCIM. Marketing has a per-user monthly limit of $100 and Engineering has $300, and each group is assigned to its own custom role. Priya, whose role is "Custom," is moving from Marketing to Engineering.

**Monday: added to Engineering.** The admin adds Priya to the Engineering group in the IdP. On the next sync she picks up the custom role assigned to that group. Nobody edits her spend limit, because users inherit a group limit as soon as their group membership changes.

**While she is in both groups.** Two different limits now cover her. The Multi-group spend limit setting under Spending defaults decides the result: $300 if it is set so that the higher limit applies, $100 if the lower one does.

**Friday: removed from Marketing.** The admin removes her from the Marketing IdP group. The next sync removes the permission that came with it, and leaving the group means she loses its limit automatically. Engineering's $300 remains.

**Later: an individual limit.** An admin gives Priya an individual limit of $200. It replaces the $300, because individual limits always override group limits regardless of which is higher. An individual limit of $400 would have overridden it as well.

At every stage, the org-wide limit remains the hard ceiling on spending.